A logistics software company locks down its Google Cloud organization: resources are shared only with approved domains, and a perimeter surrounds its projects. An engineer is about to begin setting up a project to serve Claude to freight customers, with retained data in the company's own bucket, and plans to debug permission errors as they come.

A conversation should come before any setup. Domain-restricted sharing and VPC Service Controls can each block setup of Enterprise Frontier Safeguards (EFS) on Claude Models on Google Cloud (Google managed). EFS is in beta, which Google Cloud labels Preview. A platform, meaning a company that serves Claude to its own end customers, that uses either control should talk to its Anthropic account team first. The company's Google Cloud account team can help as well.